Some users of Leila's desktop assistant connect one integration, and others connect forty. She needs a rule that tells the app when to stop showing the model every tool and start letting it look tools up.

For Model Context Protocol (MCP) clients, the recommended rule is a threshold expressed as a percentage of the model's context window, for example 1%-5%. The client loads tool definitions normally, and once the threshold is reached it switches to progressive discovery. In that mode the host holds definitions back, offers the model a `search_tools` meta-tool, and loads full definitions only as needed. The 1%-5% range is an example, so Leila picks the value herself. With the rule in place, a user whose definitions stay under the threshold gets all tools loaded, and a user whose definitions reach it gets discovery on demand.